The main chat button on the Claude Android widget is the one marked with Claude's spark icon. Tapping it instantly starts a new conversation with Claude from the home screen. It is the primary button of the widget's three, alongside the camera and microphone buttons. The widget is available on Android 8.0 Oreo and above, and chats started from it count toward the user's usage limit.